A developer on a car-wash booking bot ran the command below, saw a URL appear, and went to make coffee. Ten minutes later the link would not open the viewer.

```sh
ant beta:sessions connect sesn_011CZkZAtmR3yMPDzynEDxu7 --web --no-browser
```

This `ant` CLI command serves the Console's viewer for a Claude Managed Agents session from a local server on `127.0.0.1`, and `--no-browser` prints the URL without opening it. That URL has two limits: it works once, and it must be used within two minutes. Her coffee break ran past the window.

The fix is to run the command again and open the URL that it prints promptly. After the viewer has loaded, reloading that same tab is fine. Opening the viewer somewhere else, such as in a second browser, requires another run of the command. The local server keeps running until Ctrl+C.